**Turned off a kind of sharing, but the shares are still listed**

*We disabled one type of plugin sharing in our claude.ai organization settings. The Claude Enterprise Plugins API still returns those shares. Did the change fail?*

The list can't tell you. Shares of a kind the organization has turned off keep appearing in `GET /v1/organizations/plugins/{plugin_id}/shares`, but they give no one access while the setting is off, and the list does not show whether it is. Confirm the setting in claude.ai.

You also can't clear those entries through the API. Shares determine who can use a member-owned plugin, and its owner grants them in claude.ai to every member, a group, or named members. The API lists them and cannot change them.